**ScreenSharePlayerComponent in @zoom/videosdk-react**

`ScreenSharePlayerComponent` is a component of `@zoom/videosdk-react`, the official React SDK for the Zoom Video SDK. It renders screen share streams. The component takes a `userId` prop that identifies whose share to show, and those IDs come from the array that the `useScreenShareUsers()` hook returns. The Zoom plugin's React hooks reference in anthropics/knowledge-work-plugins demonstrates it with the first entry of that array:

```tsx
const screenshareusers = useScreenShareUsers();

<ScreenSharePlayerComponent userId={screenshareusers[0]} />
```

Screen share players have a required container, `ScreenShareContainerComponent`.